A security analyst is reviewing a request from developers who want to let an AI coding tool act with less supervision. His concern is that instructions planted in material the tool reads could hijack it, and he wants to know whether anyone has tested for that. This kind of attack is called prompt injection. Anthropic reports that, in independent evaluation, it and external red teams (outside groups that attack a system to find weaknesses) were not able to demonstrate a successful prompt injection attack against Claude Code in auto mode. In auto mode, safeguards check higher-risk actions before they run and block those flagged as risky. Anthropic also notes that auto mode relies on classification systems and does not eliminate risk.